**I'm tired of flipping between my terminal and a browser tab just to read automated review comments on my pull requests. Am I right that the Greptile plugin brings those into Claude Code?**

Yes. The Greptile plugin lets a developer view Greptile's automated pull request (PR) review comments directly from Claude Code, and resolve them there too. Greptile is an AI code review agent for GitHub and GitLab, and the comments in question are the ones it generates on PRs. According to the plugin's listing on the claude.com marketplace, handling them inside Claude Code eliminates context-switching between your terminal and browser, which is exactly the back-and-forth you describe.